**Who pays for a Claude Code mod's model calls**

The user running the session is billed when a Claude Code mod sends a request to a model. Depending on how that session authenticates, the charge lands on the user's plan, API key, or cloud provider. This follows from the mod's requests going out under the credentials of the session itself. The rule covers both model calls in the mods API: `$.model.complete`, for a standalone prompt, and `$.model.fork`, for a prompt placed after the current conversation.